A setup script for a PHP service that will call the Claude API should list Guzzle next to Anthropic's own library. The install step for the official PHP SDK pairs them, so the SDK package `anthropic-ai/sdk` and the Guzzle package `guzzlehttp/guzzle` arrive through a single Composer command:

```bash
composer require "anthropic-ai/sdk" "guzzlehttp/guzzle"
```

Once that has run, the service can import `Anthropic\Client` and create it with `new Client()`.